"Finishing work" text in a Claude Fable 5.2 system prompt tells the model to keep going until requested work is done, and one consequence is that the model asks less often. An application using it should therefore retain its own confirmation step for risky or irreversible actions. The wording that Anthropic suggests is a starting point, and developers are expected to adapt it further to their particular use case.